**Q: How does the S&P Global earnings preview skill show the way a stock reacted to past earnings, and how is that reaction measured?**

S&P Global's earnings-preview-beta report template uses an earnings-annotated stock price chart. It is a line chart of 1 year of daily closing prices, with a vertical dashed line at each earnings date. Each line is labeled with the quarter name and the 1-day post-earnings move, in green for a positive reaction and red for a negative one.

To calculate the 1-day move, compare the closing price on the earnings date with the close on the next trading day. The `createAnnotatedPriceChart` helper takes each earnings date in this shape, shown with the template's sample values:

```js
{ date: '2025-05-15', label: 'Q1 FY26', move: '+3.2%' }
```